An engineer at a large retailer works in a monorepo with hundreds of services and touches only two of them. She starts Claude Code with `claude --worktree` and would like to avoid checking out everything. She also loads two local plugin folders from one launch command.

Claude Code 2.1.76 added the `worktree.sparsePaths` setting for `claude --worktree` in large monorepos. It checks out only the directories she needs, using git sparse-checkout, so she names her two service directories there.

Her launch command needs care. The same release updated `--plugin-dir` to accept only one path, in order to support subcommands. Multiple directories require repeating the flag:

```bash
claude --plugin-dir ./plugins-a --plugin-dir ./plugins-b
```